**A narrow lookup tool for long documents**

A tool that returns only the pages or fields a task needs gives Claude efficient access to a long document on the Claude API. The model calls the tool for the relevant portion, and the rest of the document stays out of the context, so fewer input tokens are sent. This is one way to make access to large context efficient. It can add an extra call or more tokens downstream, so let an eval decide whether to use it.